While auditing models for a newsroom's headline tagger, Daniel needs ones where thinking can be switched off. One entry puzzles him: a model is listed as having no thinking support, yet it is marked as accepting the switched-off setting.

That combination is expected in the `anthropic_models` data source of the Anthropic Terraform provider. The attribute `items.capabilities.thinking.types.disabled` reports whether a model accepts thinking with type 'disabled', meaning thinking turned off. It is false exactly when a request that sends 'disabled' gets a 400 from that model, and it is true on a model that does not support thinking. For an item `m`, Daniel reads:

```hcl
m.capabilities.thinking.types.disabled.supported
```

He should not treat true as proof that every such request will go through. A request that sends 'disabled' can still be rejected for another reason, such as an effort level the model does not allow with thinking off.